**Finding the SDK and CLI versions in claude-agent-sdk-python**

To learn which Claude Code CLI is bundled with the package, read `src/claude_agent_sdk/_cli_version.py`. To learn the version of the SDK itself, read either `src/claude_agent_sdk/_version.py` or `pyproject.toml`. Each value has the semver form `MAJOR.MINOR.PATCH`, and git tags are written as `vX.Y.Z`, with a leading `v`. The values live in different files because they are separate numbers, the bundled CLI version and the SDK version of the Claude Agent SDK for Python.